**Whether a Plugin's `name` can change**

The `name` field of a Plugin object in the Claude Plugins API (Claude Enterprise organizations only) is a lowercase identifier, unique within its plugin marketplace. For an organization-owned Plugin it is fixed for the Plugin's lifetime. For a member-owned Plugin, one that lives in a member's personal plugin marketplace, it changes when the owner renames the Plugin in claude.ai. The Plugin's `id` stays the same through such a rename.